A craft brewery's stock-keeping agent had eleven refused actions last week, and the developer has to explain them to the owner. In Claude Managed Agents (beta), a tool-use event with `evaluated_permission` `"deny"` can be traced to one of three causes by looking at its `evaluation` field.

If `evaluation.type` is `"auto"` (the policy where the server checks each call) and the nested `reason_code` is `"high_risk"`, the server judged that call high-risk. If the code is `"indeterminate"`, the server denied the call without reaching a determination, which happens in situations such as the organization being out of credits or at a spend limit. If `evaluation` is missing altogether, the agent named a tool that is not enabled in the session, and no policy was evaluated. Sessions with async tools have their own rules for which calls to a tool that is not enabled produce an event.